**Logging the reason for a refusal depends on your SDK language**

Writing the error's text to a log is enough in most Anthropic SDKs when the Admin API turns down a request about External Storage, Anthropic's record of a bucket in Enterprise Frontier Safeguards (EFS, beta). That text contains the full response body, and the reason sits in its `error.details.error_code` field. The same logging in Rust captures no body at all, because the Rust SDK omits it from the text. A Rust program gets the code from the API error's `error_code()` method.